**Q: Can files I upload to the Claude API delete themselves? I'd like ten minutes for scratch data and a year for archives.**

Files can expire on a timer, but neither of those durations is allowed. Pass the optional `expires_in_seconds` form field to the Upload File endpoint (`POST /v1/files`, beta Files API). It counts seconds from the moment of upload and must fall between 3600 (one hour) and 7776000 (ninety days). Ten minutes is below the floor, and a year is above the ceiling.

```bash
curl https://api.anthropic.com/v1/files \
    -H 'Content-Type: multipart/form-data' \
    -H 'anthropic-version: 2026-10-21' \
    -H "Authorization: Bearer $ANTHROPIC_API_KEY" \
    -F 'file=@/path/to/file' \
    -F 'expires_in_seconds=7776000'
```

Choose carefully, because once the file expires its bytes are permanently unavailable.